SEP-2085, titled "Governance Succession and Amendment Procedures", is a Process-type SEP of the Model Context Protocol (MCP) project. David Soria Parra both authored and sponsored it. It was created on 2025-12-05 and submitted as pull request #2085. Its status is Final, and it is kept as a historical record of the design as it was accepted. Changes made to the protocol after finalization do not appear in SEP-2085, so the current MCP specification and its changelog are the places to find authoritative requirements.